A `web_search_result` object describes one hit inside a streamed `web_search_tool_result` block, the content block that returns web search results on the Claude Messages API. Besides `type`, it has four fields, shown in this item from Anthropic's Claude Opus 5.6 example, where the encoded string is shortened:

```json
{"type":"web_search_result","title":"Weather in New York City in May 2025 (New York) - detailed Weather Forecast for a month","url":"https://world-weather.info/forecast/usa/new_york/may-2025/","encrypted_content":"Ev0DCioIAxgCIiQ3NmU4ZmI4OC1k...","page_age":null}
```

Here `encrypted_content` is an encoded string, and `page_age` is `null`.